**If a hotline adds more messaging apps, doesn't it need more staff? How does RAINN square that with spending on AI tools?**

It does need more staff, and RAINN's CTO says so. William Bondurant of RAINN (the Rape, Abuse & Incest National Network) told Anthropic that each new channel, such as Signal or WhatsApp, brings in more contacts, so the organization has to scale its staffing of support specialists, the trained professionals who answer the National Sexual Assault Hotline. He said solutions like Claude Code let RAINN scale its technology rapidly while staying cost efficient, which allows its contact agents to scale appropriately as its reach expands. His summary was: "Every efficiency on the tech side is capacity we can put back into people."